The owner of an online shop likes the idea of software that handles tasks while he sleeps, but he worries about what it will do at 3 a.m. when something is ambiguous and nobody is watching. The team at Tasklet, whose cloud agents ran on Claude Sonnet 4.6 and Claude Opus 4.6 at the time of Anthropic's case study, weighed this kind of unattended operation. They found Claude particularly reliable there, taking careful, considered actions when uncertain. CEO Andrew Lee explained why this counted for them: "Safety and reliability matter a lot when agents are running autonomously without human oversight." The shop owner should read this as the Tasklet team's own finding from running their product, in which agents fire automatically on schedules and events.